# Advice column: "I edit forty Slack channels by hand"

*Our company is on Claude Enterprise. Whenever we want Claude to act differently in Slack, I open channel after channel in claude.ai. Is there a better way?*

Yes, the Claude Tag API. It changes Claude Tag settings, which cover whether Claude is on in Slack and how it behaves, including its instructions and model, so you can fit Claude to each team without per-channel edits in claude.ai. The API is in beta under the header `experimental-claude-tag-2026-10-21`, and only Claude Enterprise organizations can use it. To run its samples, you need an Enterprise Admin API key in `ANTHROPIC_API_KEY`.

First ask whether those forty edits are needed at all. A channel inherits by default from its workspace and from the organization's Slack defaults, which an organization owner sets in claude.ai. Any channel that ought to follow those values should have the setting left alone.

When the channels belong to one workspace and should match, make a single change at the workspace level. In the Python SDK the method is `client.beta.organization.claude_tag.slack_workspaces.update`, and it takes the `slws_` ID returned by List Slack Workspaces. Channels that store their own value keep it, and all the others follow the workspace. Instructions are the exception, since a channel's own instructions are added to the workspace's.

Uniform behavior across a workspace is one of four reasons to adjust these settings. The other three are switching Claude on or off in a single channel, approving each channel before Claude answers in it, and keeping your Slack configuration in a repository.

One question could change this advice: does your organization already use Terraform? If it does, manage Claude Tag with Terraform instead.